A solar farm operator collects 500 panel photos per inspection round and embeds them all as base64 in one call. The count is below the Claude API's 600-image maximum (100 for models with a 200k-token context window), yet the request is too big. The request size limit can be reached first: it is 128 MB on the first-party Claude API, and other platforms have their own limits.

The Files API keeps the payload small. Each photo is uploaded once and referenced by `file_id`, as in this Python SDK code:

```python
client = anthropic.Anthropic()
with open("panel-001.jpg", "rb") as f:
    file_upload = client.files.upload(file=("panel-001.jpg", f, "image/jpeg"))

block = {"type": "image", "source": {"type": "file", "file_id": file_upload.id}}
```

Many large images can still fail short of 600, so the operator should downsample or otherwise reduce dimensions or file sizes before upload. Amazon Bedrock and Claude Models on Google Cloud (Google managed) accept only base64 sources.